A developer on a dental-lab order tracker likes to build request bodies by taking a sample response and sending the whole thing back with a few values edited. Now each lab has to be registered with Anthropic, and the same shortcut looks tempting.

It doesn't fit Claude API user profiles, the records that separate one end customer's traffic from another's. Part of a new profile in a sample response looks like this:

```json
{
  "programs": {
    "cyber": null
  },
  "enforcement_status": "unrestricted",
  "enforcement_actions": []
}
```

Anthropic sets `programs`, `enforcement_status` and `enforcement_actions` itself, so all three stay out of the `POST /v1/user_profiles` request. The two enforcement fields report restrictions or bans that Anthropic has open on the profile, and `programs` reports the customer's status in Anthropic programs. The developer sends only fields meant for input, such as `name`, `metadata`, `access_type` and `external_user_details`.